How a credential entered a Claude Tag Bundle doesn't decide whether code can change it. One that a person added in claude.ai can be updated or deleted through the Claude Tag API (beta, Claude Enterprise organizations only) unless it is read-only. The control that you have is over the keys: keep the group of key holders small for any API key that carries the scope for making changes, `write:claude_tag`.